For the stronger guarantee that developers can't tamper with Claude Code policy on enrolled devices, let the operating system protect it instead of relying on server-managed delivery from the Claude Enterprise admin console. IT can use Jamf, Intune, Group Policy or similar tools to write native policies into macOS managed preferences or the Windows registry. It can also push a `managed-settings.json` file and lock it with OS-level permissions against edits by end users. Both forms of device-level deployment are known as endpoint-managed settings.